The Risk Assessment and Assumption Analysis skill in Anthropic's Bio-Research plugin attaches four critical rules to its risk-scoring phase. The first is to be brutally honest, which means trying to convince oneself of being wrong, not right. The second is to distinguish biological assumptions from technical ones. The third is to consider whether technical assumptions might improve over time. The fourth is to note which assumptions depend on earlier assumptions succeeding.